**Protected folders in Cowork**

Protected folders are locations that Cowork can neither read nor change. Examples are `~/.ssh` and some folders that other apps start programs from. The restriction holds even when a protected folder sits inside a folder that you have connected to a Cowork session. Adding a protected folder to a session directly isn't possible either.